**Q: For the issuer in Claude Desktop on 3P's OIDC settings, I pasted the whole discovery address ending in `/.well-known/openid-configuration`. That's the right value, isn't it?**

Not quite. In the `inferenceIdpOidc` object of Claude Desktop on third-party (3P), available since version 2.7032.0, `issuer` takes your identity provider's discovery URL with `/.well-known/openid-configuration` removed. It must be an HTTPS issuer that offers OIDC discovery. Check the trailing slash too: open the discovery document, and if its `issuer` value ends with a slash, end yours with one.

There is an alternative to `issuer`. Leave it unset and supply both `authorizationUrl` and `tokenUrl`, the HTTPS authorization and token endpoints. The app uses those two together when no issuer is set.